# Questions before rolling out Claude Code managed settings to engineers' machines

Managed settings are the Claude Code policy that a platform team deploys by mobile device management (MDM) or the admin console. These questions come up when the policy includes the sandbox and a hook.

*Is the admin console enough to deliver a managed hook?*
Not alone. Settings from the admin console can include the `hooks` entry, but they can't include the script file that the entry names. MDM installs the script on each machine.

*What happens on a machine where the sandbox can't run?*
With `sandbox.failIfUnavailable` set to `true` and `sandbox.allowUnsandboxedCommands` set to `false`, Claude Code won't start on an engineer's machine whose platform is unsupported or that lacks a sandbox dependency. Should the sandbox fail later, Claude Code refuses every sandboxed command. Retrying a failed command outside the sandbox isn't possible.

*Can an engineer reopen a path that the policy denies?*
An `allowRead` entry in their own settings can't reopen it once `sandbox.filesystem.allowManagedReadPathsOnly` is `true`.

*Which weakening switches can the policy hold shut?*
Under `sandbox`, set `enableWeakerNestedSandbox`, `enableWeakerNetworkIsolation`, `allowAppleEvents`, `allowNestedUserNamespaces`, `network.allowAllUnixSockets` and `network.allowLocalBinding` to `false`. An engineer's own settings then can't turn any of them on.

*Does that make the sandbox fully locked?*
No. Most of the other settings that loosen it lack a managed-only lock, and an engineer's own settings can still change them. `sandbox.excludedCommands` runs commands outside the sandbox, and `sandbox.filesystem.allowWrite` opens more paths to writes from sandboxed commands.